"Come back when you have far more tagged examples," a consultant told the founder of a drone mapping startup who asked for an automatic support sorter. The company launched recently, and its inbox holds only a small pile of messages that a support person has labeled.

The consultant was describing traditional machine learning, where a classifier requires a massive labeled dataset. A shortage of labeled training data is a key sign that an LLM such as Claude is the better choice. Because Claude is pre-trained, it can classify tickets effectively with just a few dozen labeled examples, which significantly cuts the time and cost of preparing data.

The startup can skip the long labeling project. Its developer picks a few dozen tagged messages covering the categories that matter, such as flight app bugs and billing, and builds ticket classification on the Claude API with those.